Output shape is the property that a grading method should match in an eval of a Claude app. Every input has to end with the app's output turned into a score or a pass/fail, and the right way to get there depends on the output space. A constrained space covers things like a number, a label from a closed set or structured data. An open-ended one covers free-form prose with many valid phrasings.